# Code review: a Claude Code `managed-settings.json` for Auto mode in Claude Desktop on 3P

The proposed file adds rules for the Auto mode safety classifier, which blocks actions by Claude that it judges risky. The target devices have no other Claude Code managed settings.

```json
{
  "autoMode": {
    "environment": [
      "Key internal services: the ticket tracker at tickets.example.corp"
    ]
  }
}
```

**Comment 1: `parentSettingsBehavior` is missing.** Without it, Claude Code ignores the managed policy values that Claude Desktop supplies to tasks and Code sessions. The exception is a Code session that gets `code` settings from a Claude apps gateway.

**Comment 2: `environment` omits `"$defaults"`.** In tasks and local Code sessions, Claude Code merges these lists with the `environment`, `allow` and `soft_deny` lists that Claude Desktop sends, which begin with `"$defaults"`. That doesn't rescue this file. An `allow` or `environment` list with entries and no `"$defaults"` doesn't get its built-in entries back, although Claude Desktop's own entries still apply. Before Claude Desktop 6.6395.0, Claude Desktop's list did restore the built-in `environment` entries. If deny lists are added later, note that `soft_deny` keeps its built-in rules without `"$defaults"`, while `hard_deny` without it can replace them.

The corrected file:

```json
{
  "parentSettingsBehavior": "merge",
  "autoMode": {
    "environment": [
      "$defaults",
      "Key internal services: the ticket tracker at tickets.example.corp"
    ]
  }
}
```

**Comment 3: packaging.** A macOS configuration profile for Claude Code carries the same keys, with nested settings as dictionaries and lists as arrays. A Windows registry policy holds the file's JSON in the `Settings` value under `HKLM\SOFTWARE\Policies\ClaudeCode`.